To avoid long silences on its visitor kiosks, a science museum splits every question to Claude into several tiny requests and shows the answers one after another. The trick multiplies calls and makes the explanations disjointed.

The Claude Messages API can deliver one response piece by piece instead. Adding `"stream": true` to the request that creates the Message makes the API send the response incrementally over server-sent events (SSE), so the kiosk asks the full question once and displays output as it comes.

```json
{
  "model": "claude-opus-5-6",
  "max_tokens": 1024,
  "messages": [{"role": "user", "content": "Why is the sky blue?"}],
  "stream": true
}
```

The stream is not limited to visible prose. It carries deltas, meaning incremental updates, for text, for tool use and for thinking.